At an architecture firm, staff upload big project documents to Claude, and an in-house service approves each upload. Small files pass cleanly, but large ones time out even though the inspection code finishes quickly. The developer raised the prompt timeout and saw no change.

In Inference hooks, available only to Claude Enterprise organizations, Anthropic sends a checked upload to the organization's AI security server as a file frame and waits for allow or deny. File frames ignore the prompt and tool call timeout and use a separate setting, **File verdict timeout (ms)**. Its range is 1 to 10,000ms, and its default is 10,000ms, already the maximum.

That clock includes the time spent sending the frame, so a large frame crossing a slow link can exhaust it. The developer should confirm that the setting was not lowered, then look at the network link to the server.